No buying-committee candidate is written to Common Room until the user has approved the names. With that approval, Claude saves the chosen Prospector contacts by calling `commonroom_create_object` with `prospectorContactId`, and places them in a segment when that was requested. An offer of outreach through compose-outreach comes next. This is the last of five steps in the buying-committee workflow of the account-research skill, part of the Common Room plugin in Anthropic's knowledge-work-plugins repository.